Reading the setting name `upstream.tls.ca_file`, an engineer at an elevator-maintenance firm is about to type it, dots included, at the top of `values.yaml`. The goal is for Claude to reach an HTTPS fault-log server signed by the firm's own certificate authority (CA).

On a Helm install of the Claude Enterprise MCP tunnel stack, `mcp-proxy` fields are indented under `gateway.config`, and each dot stands for a nested YAML key:

```yaml
gateway:
  config:
    upstream:
      tls:
        ca_file: /certs/firm-ca.crt
```

The path here is an example. The CA bundle itself is mounted in the proxy's container with `gateway.extraVolumes` and `gateway.extraVolumeMounts`. If the engineer later adds `allowed_ips` lines, they belong inside this same `upstream` block, never under a second `upstream` key. Edits to a running install must be applied.